**What else can `client.files()` do?**

*I know how to upload and download with the Claude Files API in Rust. After a week of testing I have a pile of uploads I've lost track of. Is there a way to see them, inspect one, or clean up?*

Yes, all three are covered. Besides `upload` and `download`, `client.files()` in the Anthropic Rust SDK offers three more methods:

- `list`, for listing files
- `retrieve_metadata`, for getting a file's metadata
- `delete`, for removing a file

For your cleanup, start with `list` to see what's there, use `retrieve_metadata` on any file you want to check, and call `delete` on the ones you no longer need. Like the rest of `client.files()`, these need no beta header.